**`end_turn` and `tool_use` take a different branch**

A handler that sees a Claude response without a usable resumption token should check the stop reason before attempting recovery. Responses that stopped with `end_turn` or `tool_use` go to their own stop-reason steps. What remains for recovery is a turn that is incomplete and has no token to resume it with. For that case the developer picks among retrying an earlier resuming request, starting the turn again, or asking Claude to continue, which are the three no-token options of Claude Platform's Resumable Messages beta.